**Let organizations manage their own seat tiers** and **Compliance API** are Config settings in Claude for Government that only a tenant administrator can set. Both appear on the tenant Config page and on the organization Config page, but at the organization level they are always read-only. They are exceptions: almost all Config settings can be set at either the tenant or the organization level.